An author with an authorization-related SEP (a proposal handled through the Model Context Protocol's SEP process), an ext-auth extension draft, a prototype, or results from a deployment needs somewhere dependable to get feedback across topics. Someone who has run into an authorization problem in practice needs to learn whether it merits a solution and whether MCP is the right home for one. The MCP Authorization Interest Group exists to serve both needs.